**Q: What's the default for personal details in a Claude support chatbot's replies: leave them in unless someone objects, or take them out?**

Take them out. For a customer support chatbot built on Claude, Anthropic recommends stripping any personally identifiable information (PII) from responses. PII is information that identifies a specific person.

There is one exception, and it has two parts: the PII has to be explicitly required, and it has to be authorized. When only one of those conditions is met, or neither has been stated explicitly, the PII is removed from the response. This step is one of the input and output guardrails recommended for deploying Claude in customer service.